A wedding photographer's backup assistant copies a shoot to cloud storage and reports that it is done. Ten minutes later the storage worker sends a checksum summary. The developer wants to forward it, and also to prune the old "copy started" exchange from the history.

The copy ran through async tools on the Claude Messages API: a first `tool_result` with `status: "running"`, then a final result under the same `tool_use_id`. The final result ends the call, so nothing more is sent for it and the checksum summary is dropped. If that summary matters, the app should keep the call running until it arrives and only then send the final result.

Pruning has a limit as well. After the call has ended, the call and its first result stay in `messages` for as long as `messages` contain a later result of that call.